**Sending a provider's own ID instead of the Anthropic model ID**

A cloud provider may identify a model by its own string, such as an Amazon Bedrock inference profile ARN, rather than by an Anthropic ID like `claude-opus-4-6`. Claude Code can translate between the two: you pair each Anthropic model ID with a provider model ID in a JSON object, and every model picker entry then calls the provider API with its paired value. That object is the `modelOverrides` setting. No translation is configured until you add it, and user, project, local and managed settings files all accept it.

```json
{ "modelOverrides": { "claude-opus-4-6": "arn:aws:bedrock:us-east-1:123456789012:inference-profile/example" } }
```